A WCAG 2.1 AA compliance report that names specific issues, rates their severity and gives remediation steps can be produced from a shared design or URL. The audit behind it looks at WCAG compliance along with color contrast, screen reader and keyboard navigation. Two integrations strengthen it: the Figma MCP connector, and analytics that supply real usage data. Users of the Design plugin from `anthropics/knowledge-work-plugins` request this report by typing:

```
/accessibility
```